**Two Claude Code migrations compared: Bun and a Python codebase**

Anthropic's article of July 16, 2026 covers two migrations that differed in design, checking and reported outcomes.

| | Jarred Sumner (Bun) | Mike Krieger |
|---|---|---|
| Languages | Zig to Rust | Python to TypeScript |
| Size | A million lines | 165,000 lines |
| Rulebook | Mainly lookup tables, same structure | A design document, redesign |
| Compiler during translation | Banned from the loop | Run inside every loop |

The two were also checked differently. Bun had an existing test suite, which passed 100% in CI before merge. In Krieger's project, Claude designed an end-to-end test suite of its own, ran it autonomously overnight, fixed what broke and re-ran it four nights in a row. Anthropic says this surfaced "paper cuts" that no list of scenarios would have predicted.

For Bun, which was in production when the article appeared, Anthropic reported measured results. A benchmark of 2,000 repeated builds went from 6,745 MB of memory down to 609 MB, and every leak detectable by the team's tooling had been fixed. On Linux and Windows the binary shrank by 19%. HTTP serving and real-world workloads like `next build` and `tsc` ran 2–5% faster through cross-language optimization. One tradeoff was that about 4% of the Rust code was in "unsafe" blocks, mostly single-line pointer operations at C/C++ boundaries.

Anthropic states that each migration is different and that its guide should not be followed blindly. It asks readers to use the guide as a starting point and to plan their own migration with Claude before committing.